# How to Extract a Recipe Ingredient With the Ruby SDK

This procedure uses structured outputs, a stable Claude API feature that returns a response matching a JSON schema, through the Claude Ruby SDK and Claude Opus 5.6, one of the supported models.

**Step 1: Create the model class.** Subclass `Anthropic::BaseModel`. Each field is one line that starts with `required` or `optional`, followed by a symbol for the name and a type.

**Step 2: Close the set of values where you can.** An ingredient's aisle comes from a short fixed list. `Anthropic::EnumOf` declares an enum field that is constrained to the symbols in its brackets.

**Step 3: Allow two types where the data varies.** A quantity may be a number such as 2.5 or a phrase such as "a pinch." `Anthropic::UnionOf[Float, String]` declares a union, which the SDK maps to `anyOf` in the JSON schema.

**Step 4: Describe the unclear fields.** The `doc:` keyword attaches a description to a field, which makes the generated schema more informative.

```ruby
class Ingredient < Anthropic::BaseModel
  required :name, String
  required :aisle, Anthropic::EnumOf[:produce, :dairy, :pantry]
  required :quantity, Anthropic::UnionOf[Float, String]
  optional :preparation, String, doc: "how the ingredient is cut or cooked first"
end
```

**Step 5: Send the request.** With `client` as your SDK client, pass the class itself as `format` inside `output_config`.

```ruby
message = client.messages.create(
  model: Anthropic::Model::CLAUDE_OPUS_5_6,
  max_tokens: 1024,
  messages: [{ role: "user", content: "Extract the ingredient: 2 onions, finely diced" }],
  output_config: { format: Ingredient }
)

message.parsed_output
```

**Step 6: Read the result.** `message.parsed_output` returns an `Ingredient` instance, the same class that was given as the format.